When a product photo is already attached as a reference, a phrase like "beige sneaker with suede toe and ripstop body" adds nothing the image lacks, and the QuickDesign skill holds that such wording weakens the signal from the reference. Claude is therefore told to cut any prompt text describing what the reference images show, leaving the images to carry that information. The instruction appears in the checklist Claude runs before generating, at the end of the QuickDesign skill's multi-reference pattern guide in anthropics/claude-plugins-community.